**Getting a plan from a Claude Code teammate before it implements**

For complex or risky work, such as refactoring an authentication module, you may want a teammate to produce a plan first. Claude Code agent teams (experimental, off unless `CLAUDE_CODE_EXPERIMENTAL_AGENT_TEAMS=1` is set) handle this through the mode of the lead, the main session that spawns teammates. When the lead is in plan mode at spawn time, the new teammate stays in plan mode until it has a plan ready. The order of steps is to launch the lead with the `--permission-mode plan` flag and only then request the teammate, for example "Spawn an architect teammate to refactor the authentication module."